"One day of planning let us spend the rest of the week executing, not improvising," said Adam Hnaien about the second day of the Built with Opus 4.7 Claude Code hackathon. On that day no code was written; every milestone, issue and acceptance criterion was laid out on a GitHub Project board instead. Adam, a self-taught engineering student, had found his teammate Idriss Benguezzou, a French industrial-software engineer holding a Master's in data/AI, in the event's teammate-finding Discord channel. What they planned was ARIA (Adaptive Runtime Intelligence).